An operations manager at a furniture company needs a simple tracker for her team's supply requests. Engineering has told her it will have to wait, because the developers are committed to the product roadmap. A colleague in marketing is stuck in the same queue with a campaign page.

Lovable's listing in the Claude Marketplace speaks to this situation. It says Lovable gives everyone in the workplace a way to build four kinds of things themselves: internal tools, landing pages, experiments and campaigns. The stated benefit is that people do not have to wait for technical resources or compete with existing product priorities. The manager's tracker is an internal tool, and her colleague's page fits under landing pages and campaigns. Each of them would describe the project to Lovable in plain language, and Lovable would handle the setup, the architecture and the code.